**Am I right that Zoom Agentic Search lets me ask about past meetings from inside Claude, without digging through transcripts?**

Yes. Anthropic says Zoom Agentic Search answers questions inside Claude using the latest meeting summaries, work conversations, documents and connected third-party sources. Teams get permission-aware results without analyzing raw transcripts or chaining tools together. Its reach goes beyond meetings, since documents and connected third-party sources are used as well. Zoom Agentic Search is listed on Claude Marketplace, where teams find partner tools and services for Claude, and was among the productivity apps announced on November 4, 2026.